Giving a customer their own tokens starts with your app's settings, before the customer is involved. The customer here approved only the deprecated scope `org:billing_attribution` in Claude Platform Linked billing (beta), so they have no token of their own. Your app first needs the newer billing scope and the setting that allows refresh tokens. In the Claude Console, open the app, switch on `billing:attribution` in the **Billing** group, and switch on **Offline access**. Both controls are on the **Permissions** tab.